**Keeping Microsoft 365 actions off past December 9, 2026**

An admin who wants Claude to stay unable to send or change things in Microsoft 365 can't rely on the default block lasting. Tools that are blocked only by default are due to be switched on, with the Needs approval setting, on or after December 9, 2026. Setting individual tools to Blocked, or setting the entire connector to Blocked, keeps them out of that change. This concerns the write tools of Claude's Microsoft 365 connector for work or school accounts.